**Q: I work on a medical device, and I'm a bit worried the protocol generator in anthropics/healthcare just pastes drug wording into everything. Am I right that it doesn't check for that?**

That belief is mistaken, at least as the instructions are written. The clinical-trial-protocol skill in Anthropic's anthropics/healthcare repository supports both medical devices (IDE pathway) and drugs (IND pathway). The quality checks in Step 3, which writes the intervention sections, tell Claude to verify that the content is specific to the intervention. One checklist item reads "Intervention-specific content (device vs drug terminology used correctly)". Another requires that the dose modifications section be appropriate for the intervention type. Claude performs these checks on its own draft before finalizing, and the skill's disclaimers still say that professional consultation is required.